**Finding a channel's Claude Tag settings**

To see or manage the routines, untagged replies, memory, channel instructions or connections that Claude Tag uses in a channel, find any reply from Claude and select the Configure link beneath it. That link leads to the channel's Configure page. Since these pages exist one per channel, a person working with Claude in three channels has three Configure pages. The organization's setup determines which items that person may edit.